A research assistant wants Claude to open a few web pages and report on them, several times in a row, without restarting her browser for each question.

The tool runner in the Anthropic Python SDK handles this with the beta browser toolset, `browser_toolset_20260801`. She opens her driver as a context manager and passes the instance in `tools`. `MyBrowser`, `example_policy` and `backend` are her own code, because the SDK ships no driver and no URL policy.

```py
from anthropic import Anthropic
from my_browser import MyBrowser, example_policy

with MyBrowser(backend, url_policy=example_policy(["example.com", "iana.org"])) as browser:
    runner = Anthropic().beta.messages.tool_runner(
        model="claude-sonnet-5-6",
        max_tokens=1024,
        tools=[browser],
        messages=[{"role": "user", "content": "Open example.com and tell me the page heading."}],
    )
    for message in runner:
        print(message)
```

Closing the browser is her job, since the runner never does it. For that reason one instance can serve several runs, so she can start further runners inside the same `with` block.